**Was Anthropic's Claude Managed Agents test of Claude Haiku 5.5 against Claude Haiku 4.5 apples to apples? I assume both models reasoned the same amount.**

They did not. Anthropic set Claude Haiku 5.5's effort to `medium` and sent neither a thinking setting nor an output limit for either model. Thinking, the reasoning a model does before it answers, was left to the settings that Claude Managed Agents itself applies to each model.

In that October 2026 test of 79 scripted agent tasks, Claude Haiku 5.5 used thinking in 59% of requests and Claude Haiku 4.5 in 22%. Read the pass rates and costs as a comparison of each model as served by Claude Managed Agents, not as a comparison at equal settings.